A parcel always has a destination but may lack delivery instructions. To express that in a schema for Claude structured outputs built from a PHP 8 class, declare `public string $destination;` and `public ?string $instructions;`. The Claude PHP SDK makes the first a required field and the second an optional one. What separates them is the nullable type, written `?type`: properties with it are optional, and every non-nullable property is required.